**Putting forms, pickers and charts in the chat**

A Model Context Protocol (MCP) server can present interactive elements right inside the chat: a form widget, a searchable picker, a confirmation dialog, a chart, or a status display that updates live. Sandboxed iframes are the means by which such elements are rendered. Adding this kind of UI to a server is the job of `build-mcp-app`, a skill in the MCP Server Dev plugin from the Claude plugin marketplace.